**Q: If the ad-manager skill marks my campaign "No verdict," that's just a polite way of saying it failed, isn't it?**

A: It isn't. In the diagnostics reference of the ad-manager skill in Anthropic's Small Business plugin, No verdict is a real status, separate from Problem. It applies when a campaign has no conversion tracking or when its data is below the minimum volume needed to judge it. The reference tells Claude to use it because it is "far better than a confident judgment on nothing." In its Okonkwo Mechanical example, a Brand Awareness campaign spent $400 and showed 0 leads, but it had no conversion event, so it received No verdict: it was never set up to be measured.